A solar installer's software team uses Claude Platform on AWS. Their scheduling agent should revise its plan whenever a crew-calendar lookup turns up a conflict, and one engineer has proposed a Claude Mythos model for the job.

The behavior they need is interleaved thinking, where Claude reasons after a tool returns and before its next call. On Claude Platform on AWS, no Mythos model is listed for it. The Messages API and Managed Agents both have it available for:

- Claude Fable 5.2, 5.1 and 5
- Claude Opus 5.6, 5.5, 5, 4.8, 4.7 and 4.6
- Claude Sonnet 5.6, 5.5, 5 and 4.6
- Claude Haiku 5.5

Claude Opus 4.5 and Claude Haiku 4.5 are in beta through the Messages API, only with the deprecated extended thinking and the `interleaved-thinking-2025-05-14` header.